Lock Screen Widgets, a setting in iOS under Settings > Face ID & Passcode, controls whether private values in a Claude-made widget are hidden on a locked device. iOS hides those values only if the setting is turned off. Claude tries to mark values such as money, health, and messages as private, but it can miss some. Widgets that Claude makes for iPhone and iPad are in beta on the Pro, Max, and Ultra plans.